Where does effort go when a request already has a thinking configuration? In the beta Rust SDK for the Claude API, it belongs to a separate part of the request, the output config. A request that uses adaptive thinking together with high effort therefore calls two setters on its `MessageCreateParams`: `thinking` for the thinking config, and `output_config` with `OutputConfig::new().effort(EffortLevel::High)` for effort. Which effort settings are valid depends on the model.

```rust
use anthropic::types::messages::{
    EffortLevel, OutputConfig, ThinkingConfigAdaptive, ThinkingDisplayMode,
};

let params = params
    .thinking(ThinkingConfigAdaptive::new().display(ThinkingDisplayMode::Summarized))
    .output_config(OutputConfig::new().effort(EffortLevel::High));
```